A market-research firm is adding a feature in which Claude visits retailers' sites, works their filters and notes prices. While writing the technical overview, the developer reaches the line on how long page text and screenshots are kept once they are sent to Claude.

The feature uses the browser use tool, `browser_toolset_20260801`, and that tool is eligible for zero data retention (ZDR). The eligibility carries one condition: restrictions apply to Covered Models. The developer should therefore check whether the chosen model is a Covered Model before describing the feature as ZDR.

Eligibility is also separate from having an arrangement. Screenshots, page text and tab state returned to Claude are part of the API request content. They follow the organization's ZDR arrangement if it has one, and the standard retention policy otherwise.